**I've been told the SAPUI5 MCP Server plugin includes a linter and a manifest check alongside its docs lookup. Is that right, and what else comes with it?**

That's right. The Claude marketplace listing for SAPUI5 MCP Server, an MCP server for SAPUI5/OpenUI5 development, shows ten tools, and `run_ui5_linter`, `run_manifest_validation` and `get_api_reference` are among them. Grouped by the verb that starts each name, the complete set is:

- Six "get" tools: `get_guidelines`, `get_api_reference`, `get_project_info`, `get_version_info`, `get_integration_cards_guidelines` and `get_typescript_conversion_guidelines`.
- Two "create" tools: `create_ui5_app` and `create_integration_card`.
- Two "run" tools: `run_ui5_linter` and `run_manifest_validation`.

Three of the ten have "guidelines" in their names: `get_guidelines`, `get_integration_cards_guidelines` and `get_typescript_conversion_guidelines`.